A platform engineer inherits a domain with a cluttered list of TXT records. Two of them start with `v=MCPv1`, and others belong to unrelated services. He worries that the older MCP entry will shadow the one he just added, and considers wiping the lot.

He does not need to. During `mcp-publisher login dns`, the official MCP Registry (in preview) tries all valid published MCP keys, so a different key in another TXT record does not take precedence over the correct one. The requirement is that at least one record contains the public key for the private key used by the login command.

Cleanup should be selective. He should remove retired MCP authentication records when they are no longer needed, while preserving keys still in use and the TXT records for other services.